Keiko's Model Context Protocol (MCP) client shows a progress bar while a server renders long reports. After moving to MCP specification revision 2026-07-28, she opened one long-lived channel for server updates and waited there for progress messages, but the bar never moved.

The channel she opened is `subscriptions/listen`, which that revision introduced for change notifications only. A client opts in to specific types: `toolsListChanged`, `promptsListChanged`, `resourcesListChanged` and `resourceSubscriptions`. The server acknowledges the opt-in and tags its notifications with `io.modelcontextprotocol/subscriptionId`. Request-scoped notifications, such as `notifications/progress` and `notifications/message`, do not use that stream; they continue to flow on the response stream of the request they relate to. Keiko's fix is to read progress updates from the response stream of the report request itself and keep `subscriptions/listen` for list and resource changes.